**Manual sandbox stop on self-hosted Claude Managed Agents**

Stopping a sandbox by hand is the procedure for ending a session's code on a self-hosted Claude Managed Agents server when a pause doesn't stop it. Use it in two cases: you suspect that the sandbox is compromised, or its session is still `pausing` after a minute. It exists because compromised code can freeze its worker and keep running with the sandbox's network access. The procedure requires an administrator's credential and a terminal, both set up the same way as for pausing an agent.